**Q: I noticed `fallback-credit-2026-07-01` on my outgoing Claude requests and never added it. Where's it from, and can I turn it off?**

A: The client-side refusal fallback middleware (beta) adds it to every request that it handles. Whether you can change that depends on the SDK. In Python, TypeScript, C#, Java and Ruby, it's the default value of the middleware's `betas` option, which you can set yourself. The Go and PHP SDKs always send `fallback-credit-2026-07-01` and don't offer that option. Removing it has a cost: an empty `betas` list sends no betas, and refusals then arrive without a credit token. On streaming requests, a refusal with no token partway through the output is returned to you instead of being retried.